**MCP Inspector and server logs for "Unexpected error while invoking tool"**

MCP Inspector is the first check when a Claude connector shows "Unexpected error while invoking tool", the error for a tool call that the MCP server answered with an error result. Run the same call against the server in MCP Inspector and compare its result with what Claude reports. Next, look in the server's logs for the tool handler's error at the time of the failure, and see whether every user or one account is affected. If no cause emerges, report the problem to Anthropic with the tool name and failure time.